**Pulling one field out of a Claude Code JSON response**

The JSON that `claude -p --output-format json` returns bundles the answer with a session ID and metadata, while a script often needs a single part. Text answers live in `result`, and the data from a `--json-schema` run lives in `structured_output`. Piping Claude Code's response to a parser such as jq isolates either one:

```bash
# Structured output
claude -p "Extract function names from auth.py" \
  --output-format json \
  --json-schema '{"type":"object","properties":{"functions":{"type":"array","items":{"type":"string"}}},"required":["functions"]}' \
| jq '.structured_output'

# Text result
claude -p "Summarize this project" --output-format json | jq -r '.result'
```